A community theater's volunteer copies a Python example from an old blog post so that Claude can answer cast questions about a long script without reprocessing it each time. The first run stops here:

```text
AttributeError: 'Beta' object has no attribute 'prompt_caching'
```

The example was after prompt caching, which lets the Claude API resume from a prompt prefix it has already processed, but it used an outdated path in the Anthropic Python SDK. This error typically shows up when following old code examples or after upgrading the SDK. Prompt caching is available on `client.messages`, so the fix is to drop the beta prefix.

```python
# Outdated
client.beta.prompt_caching.messages.create(**params)

# Correct
client.messages.create(**params)
```

The Messages API caches only on opt-in, so `params` needs `cache_control`, for example `{"type": "ephemeral"}` at the top level.